A product manager runs a coding assistant used by many separate customers, and parts of its working context are reused between them. He asks whether one customer's ordinary-looking chats could affect what the next customer gets. Anthropic's guide "Zero Trust for AI Agents" says they can, through shared context poisoning. This attack exploits reused or shared contexts in multi-tenant environments, where several customers use one system. Attackers inject data through normal interactions, and that data influences later sessions. A new user session may inherit the poisoned context. The guide lists three possible outcomes for that new user: misinformation, unsafe code execution or incorrect tool actions. It treats the attack as a form of memory and context poisoning.